Sending a post-closing integration report to people outside the privilege circle can waive privilege, because such a report is built from the purchase agreement, diligence findings and integration records and takes on their privilege and confidentiality status. Readers are therefore told to confirm who will receive it before it goes out. That caution, preceded by a work-product header, sits at the top of each `--report` output from the integration-management skill, which belongs to the corporate-legal plugin in Anthropic's claude-for-legal.